Renée manages eight reps, and their account briefs arrive in eight different shapes. She has just spent a session in Claude Cowork refining one brief until it matched her standards, and she wants that version to become the team's norm.

A plugin skill such as /account-research, from the Sales plugin, is a starting point. Renée can customize it with her own practices, or save the work done in the task as a new skill, with a prompt like this:

```
Make what we've done in this task so far into a skill, or edit the /account-research skill with my feedback.
```

The customized /account-research then carries her ICP (ideal customer profile), her section order and her opener style. When she shares it with teammates, every rep researches accounts the same way, and managers see a consistent brief no matter who built it.